The `/law-student:customize` skill in Anthropic's claude-for-legal repository calls the "no rewriting your writing" rule on `/legal-writing` and `/irac-practice` "load-bearing." Its reason is that the value of those law-student plugin skills is structural feedback, not ghost-writing. Should a user ask to turn the rule off, Claude is told to flag it as guardrail degradation and confirm that the user understands the plugin will not write their work for them.